The `status` field can't tell a call's first running result apart from a later report of new output, since both carry the same value. A developer extending Anthropic's Python async tool loop tutorial for the Claude Messages API therefore has to make the history helper, `add_results`, separate the two some other way. Should the helper leave one of these reports out, the loop retains the output and makes no request. The waiting and collecting code needs work too, because it reacts only to finished calls. These are the changes required for sending progress updates.